Contacting the Anthropic account team comes before linking a cloud account in Anthropic's Verification Portal whenever one of four conditions holds. The account may already have zero data retention (ZDR) or a data retention exemption. Your company may offer ZDR to its end customers. A different Anthropic organization of yours may be using the account. Or the account may be an AWS GovCloud (US) account, or the standard account associated with one. Run through the four for any AWS account, Google Cloud project, or Azure subscription you intend to link.